**Have an org on Claude Platform on AWS. Good enough for holding user profiles across all our clouds?**

For two of the three. User profiles (the `uprof_` records that tie Claude requests to an end customer) can live in an organization on Claude Platform on AWS when the requests go through Amazon Bedrock or Vertex AI, and a Claude API organization works for those platforms too. Microsoft Foundry is the exception: profiles for Foundry requests are created in a Claude API organization, and only deployments hosted on Anthropic are covered. None of the three clouds offers `/v1/user_profiles` itself. Whichever organization you choose, link your AWS account, Google Cloud project or Foundry-holding organization to it before sending an ID.